**Budgeting a series of eval rounds**

Consider a plan for four improvement rounds on a Claude API app, at three reps each, where one pass over the eval at one rep costs $2. The baseline also has to be run, making five runs, so the spend is 5 × 3 × $2 = $30. A rough extra amount covers per-round analysis turns, usually minor beside the eval. In general form, with N rounds, R reps and $X per pass, this is the hill-climb's total loop cost, `(N + 1) × R × $X`.